**`aws configure sso` for Claude Code on Amazon Bedrock**

`aws configure sso` creates an AWS SSO profile, which signs you in through IAM Identity Center in the browser and supplies temporary credentials. A Claude Code user on Amazon Bedrock runs it when no such profile exists yet.

```bash
aws configure sso
```

The command asks for an SSO start URL and an SSO region. Your AWS administrator can provide both, or you can look them up under **Access keys** in your AWS access portal.